The theme-factory skill in Anthropic's anthropics/skills repository gives Claude four steps for styling a slide deck or other artifact. First, Claude is to display `theme-showcase.pdf`, the file showing all available themes, without making any modifications to it. Second, it is to ask which theme to apply. The third step is to wait for explicit confirmation of the choice, and the fourth is to apply the selected theme's colors and fonts to the deck or artifact.